**The 30-second refresh token rule in Linked billing**

A refresh token in Linked billing (Claude Platform OAuth, beta) must not be reused more than 30 seconds after its first use. A back end that presents the token again past that point ends the connection between the app and the customer's Claude organization. Anthropic doesn't email the customer's Admin and Billing members about this ending, so no message from Anthropic explains why the app is no longer linked.